**Philosophy and Deduced Topic Compared in canvas-design**

An artwork made under the canvas-design skill, from Anthropic's anthropics/skills repository, draws on two inputs. One is the design philosophy, a written aesthetic worldview. The other is the deduced topic, a subtle conceptual thread that Claude is told to identify in the user's original request before creating the canvas. The skill labels that identification a critical step.

| | Design philosophy | Deduced topic |
|---|---|---|
| What it provides | The aesthetic language | The "soul" of the piece |
| Relation to the request | Kept generic, with no mention of the art's intention | Taken from the original request |
| Role in the canvas | The foundation and guiding principle | A subtle, niche reference, not always literal, always sophisticated |

The skill describes the topic as "quiet conceptual DNA woven invisibly into form, color, and composition." It must be refined enough to deepen the work without announcing itself. A viewer familiar with the subject should feel it intuitively, and everyone else should simply experience a masterful abstract composition. To explain this, the skill tells Claude to think like a jazz musician quoting another song: only those who know will catch it, but everyone appreciates the music.

Once both inputs exist, Claude anchors the piece with simple phrases or details positioned subtly, and with a limited color palette that feels intentional and cohesive. The skill also asks Claude to embrace a paradox, the use of analytical visual language to express ideas about human experience. The finished work should feel like an artifact proving that something ephemeral can be studied, mapped and understood through careful attention.